An administrator at a university library runs the Claude Enterprise MCP tunnel to a catalog search server on several Docker Compose hosts, with the library's own server certificate. The wrong ID is now fixed in the files, and he has drafted a script to update every host simultaneously.

That script doesn't match the procedure. With your own server certificate, applying the change is the final step in deploying a corrected MCP tunnel domain or ID. On Docker Compose, you apply it on each host whose `.env` or token changed, one host at a time. For a Kubernetes install, you apply it in the cluster. Afterward, he tests the tunnel with a tool call.

A research preview tunnel, shown in claude.ai with a **Beta** badge or **Beta token** or without a **Connect tokens** section, follows this only on release 3.0.0 or later.